Square brackets aren't allowed in a Python keyword argument, which stalled a developer at a bookkeeping app who wanted to fetch Anthropic's recently changed cases with the `updated_at[gte]` filter.

In the Python SDK, that filter of the Safety Cases API (in beta, part of the Compliance API) is spelled `updated_at_gte`. On Claude Platform, the client uses a Console Admin API key that was created while the API was available to the organization:

```python
import os
import anthropic

client = anthropic.Anthropic(api_key=os.environ["ANTHROPIC_ADMIN_KEY"])

cases = client.beta.compliance.review.cases.list(
    updated_at_gte="2026-11-23T18:15:34Z",
    order_by="updated_at",
    order="asc",
    limit=100,
)

for case in cases:
    print(case.id, case.status.type, case.updated_at)
```

The call lists Safety Cases, which Anthropic sends for the team to review, that opened, closed or got a Safety Notice since that time. `limit=100` sets the page size and doesn't cap the total, because the `for` loop fetches more pages automatically.